# Questions about model groups in workspace rate limits

These answers concern the `anthropic_workspace_rate_limits` data source in the Anthropic Terraform provider, which returns a workspace's rate-limit entries in `items`. A model group is a rate-limit group that covers a family of models.

**How do I learn which models an entry covers?**
Read `items.models`, a list of Strings naming the models that the entry's limits apply to. Aliases are included.

**Why is `models` sometimes `null`?**
It is `null` when `group.type` is anything other than `"model_group"`.

**Why do two workspaces show different model lists?**
The list covers the models that the workspace in question has access to, so it can differ from one workspace to another.

**What is the group called?**
`items.group.model_group` has a `display_name` with a human-readable name, for example `Claude Sonnet 4.x`. That name is meant for display only and may change.

**Is there an identifier that stays fixed?**
Yes. The model group, like every group type under `items.group`, has a read-only `id`, an opaque string such as `rlg_01VPTCmyiu5ZLsWkcxYG2pY8`. It never changes and is identical across organizations. An entry's own identifier behaves differently, because it differs per organization.

**Where are the numbers themselves?**
They are in `items.limits`. Each element has four read-only attributes, `type`, `value`, `org_limit` and `source`. The `type` String names the limiter type, with `requests_per_minute` and `input_tokens_per_minute_cache_aware` as examples.